A warehouse scheduling tool uses the Claude API to plan delivery routes. A developer changes the model from an earlier generation to Claude Opus 4.7, leaves the rest of the request alone, and every call comes back with a 400 error. The request still contains the number that she once set to size Claude's reasoning.

That number is `budget_tokens`, the parameter for extended thinking, the older way of configuring Claude's thinking. Claude 4.7 and later models return a 400 error when a request sets it.

The fix is to remove `budget_tokens` and switch the request to adaptive thinking, which is the configuration to move to on Claude 4.6 and later models. For complicated routes where she wants deeper reasoning, she controls thinking depth with effort.